An outside accountant named Tobias notices that a client's crypto transactions keep landing in the wrong ledger accounts. He isn't starting from nothing; he wants the existing mappings checked and repaired, and he wonders whether the tool his firm installed only builds new ones.

It covers repairs too. The `tres-erp-rule-suggestions` skill, part of the TRES Finance plugin for Claude Code, names three kinds of request in its description:

```yaml
Trigger: user asks to create, review, or fix ERP rules / accounting mappings for an organization.
user_invocable: true
```

Creating, reviewing and fixing all count as triggers, whether the user speaks of ERP rules or of accounting mappings. Tobias can therefore ask Claude Code to review or fix the client organization's rules on Tres Finance. The setting `user_invocable: true` marks the skill as one that a user can invoke himself.